It is easy to misread a Claude Tag Bundle's credential list and conclude that some entries give Claude view-only access to a service. The flag behind that impression answers a different question: can the Claude Tag API change this credential? That flag is `read_only`, and it carries no information about what Claude can do. The Claude Tag API is a beta that only Claude Enterprise organizations can use.